**Porting guide: carrying one tool definition across Claude SDK languages**

The tool runner (beta) automatically executes the tools that Claude calls. It ships in the Python, TypeScript, C#, Go, Java, PHP and Ruby SDKs. This guide follows a single tool, `get_timezone`, from an async Python prototype into TypeScript and C#.

**Starting point: Python with the async client.** Code that uses the async client swaps `@beta_tool` for `@beta_async_tool` and declares the function with `async def`.

```python
@beta_async_tool
async def get_timezone(city: str) -> str:
    """Look up the time zone of a city.

    Args:
        city: The city name
    """
    return "UTC+1"
```

**Target 1: TypeScript with Zod.** The name, description and input shape become explicit fields of an object passed to `betaZodTool`. The `inputSchema` is a Zod schema, and `run` is an async function that returns the result. Confirm that Zod is at 3.25.0 or higher before starting.

```typescript
import { betaZodTool } from "@anthropic-ai/sdk/helpers/beta/zod";
import { z } from "zod";

const getTimezoneTool = betaZodTool({
  name: "get_timezone",
  description: "Look up the time zone of a city",
  inputSchema: z.object({ city: z.string().describe("The city name") }),
  run: async (input) => "UTC+1"
});
```

**Target 2: C#.** Create a `BetaRunnableTool`. The input description moves into `Definition` as a JSON schema, and the function body moves into the `Run` delegate, which is invoked when Claude calls the tool.

| Piece | Python (async client) | TypeScript (Zod) | C# |
|---|---|---|---|
| Helper | `@beta_async_tool` | `betaZodTool` | `BetaRunnableTool` |
| Input description | Type hints and docstring | `inputSchema` | JSON schema in `Definition` |
| Logic | `async def` body | `run` | `Run` |